**Q: How are array fields written on the `ant` command line? I want the built-in toolset plus my own docs-search tool on one agent.**

Repeat the flag once per element. In Anthropic's `ant` CLI for the Claude API, `--tool`, `--event` and `--message` are repeatable, and every occurrence appends one element to the array. For the beta Managed Agents resource:

```sh
ant beta:agents create \
  --name "Docs Agent" \
  --model '{id: claude-opus-5-6}' \
  --tool '{type: agent_toolset_20260401, default_config: {permission_policy: {type: auto}}, configs: [{name: web_fetch, enabled: false}, {name: web_search, enabled: false}]}' \
  --tool '{type: custom, name: search_docs, description: Search the docs, input_schema: {type: object, properties: {query: {type: string}}}}'
```

The first `--tool` is the built-in toolset, here with web access off; the second is the custom tool. Appending happens only among flags: if a stdin body also holds that array, the flags replace it.